# Worked Example: A Participant Roster in the Zoom Video SDK for Web

Suppose a web app needs a text roster of everyone in a Zoom Video SDK session, showing who has video on, who is muted and who is sharing. The method and field names below come from the API reference in the partner-built Zoom plugin for Claude.

The session starts with two lifecycle methods of `VideoClient`: `init(language, dependentAssets, options?)` initializes the SDK, and `join(topic, token, userName, password?, timeout?)` enters the session. Like `leave(end?)`, both return an `ExecutedResult`. The roster then comes from `getAllUser()`, which returns a `Participant[]`.

```typescript
function printRoster() {
  for (const p of client.getAllUser()) {
    console.log(p.userId, p.displayName, p.bVideoOn, p.muted, p.audio, p.sharerOn);
  }
  const host = client.getSessionHost();
  if (host) console.log(host.displayName);
}
```

Each `Participant` carries a numeric `userId` and a `displayName`. The booleans `bVideoOn`, `muted` and `sharerOn` cover video, muted audio and screen sharing, and two more, `bShareAudioOn` and `isHost`, report audio sharing and host status. The `audio` field is a string limited to `''`, `'computer'` or `'phone'`.

The `if (host)` guard is there because `getSessionHost()` can return `undefined`. A lookup with `getUser(userId)` needs the same care. For the local user's own row, `getCurrentUserInfo()` returns a `Participant`, and `getSessionInfo()` supplies a `SessionInfo` about the session. The methods `isHost()`, `isManager()` and `isOriginalHost()` describe the current user's role.

To refresh the roster in response to an event, register the function with `on(event, callback)`, and unregister it with `off(event, callback)`.